**Q: Claude Code says Code Mode "isn't offered yet through a gateway or proxy." I assume I have to unset `HTTPS_PROXY`?**

You can leave `HTTPS_PROXY` set. What has to go is the gateway configuration, and only if you're free to drop it.

Code Mode is Claude Code's experimental feature where Claude writes JavaScript that makes tool calls. For the reason `it isn't offered yet through a gateway or proxy`, there are two paths:

- **Turn off Code Mode** to stop seeing the line if your administrator set up the gateway, if you need the gateway, or if you use Claude for Government.
- **Connect directly** in any other case, by removing the gateway's settings and its key, then starting a new session.

A sign-in to a Claude apps gateway needs extra cleanup: remove its entries from your user settings and run `/logout`, which also removes saved MCP server logins and plugin secrets.